An agent keeps working after a third-party service refuses its key. That is expected in Claude Managed Agents (beta): the authentication or downstream error is emitted, but it does not prevent the session from going on. The bad value was not caught earlier because nothing checks it when it is saved. Vault credentials are stored as provided, and the first point at which an invalid one shows itself is session runtime.